`engines` in a Claude Code plugin manifest (`plugin.json`) declares which Claude Code versions the plugin works on. It is an object whose `claude-code` key holds a semver range, and the field requires Claude Code v2.1.323 or later. Versions v2.0.15 through v2.1.75 reject a manifest that has the field with an `Unrecognized key` error, so omit it if the plugin must keep working on those releases.

```json
{
  "name": "deploy-tools",
  "engines": { "claude-code": ">=2.1.400" }
}
```